A developer at a call-center operator authenticates incoming screening requests by comparing the whole signature header to one computed string with `==`. He hashed only the body, and nothing matches.

His service is an AI security server for Inference hooks, a Claude Enterprise feature. The `webhook-signature` header holds one or more space-separated `v1,<base64>` values. Each is an HMAC-SHA256 over `{webhook-id}.{webhook-timestamp}.{raw body bytes}`, so two other headers are part of the signed payload. The server splits the header and accepts the request if any value matches, using a constant-time comparison.

In this Python code, `key` is the decoded signing secret, `body` is the raw bytes, and the other variables hold the three headers:

```python
import base64
import hashlib
import hmac

payload = f"{message_id}.{timestamp}.".encode() + body
expected = b"v1," + base64.b64encode(
    hmac.new(key, payload, hashlib.sha256).digest()
)
valid = any(
    hmac.compare_digest(expected, candidate.encode())
    for candidate in signatures.split()
)
```